**Briefing: the TouchDesigner plugin for Claude**

*Purpose.* The TouchDesigner plugin is listed in the Claude plugin marketplace on claude.com. It lets a user build and refine TouchDesigner projects with Claude.

*Prerequisites.* Two conditions apply. TouchDesigner must be installed, and the tdmcp.tox component must be running inside it.

*Level of access.* The plugin's listing carries a warning about how much control the user hands over: "Claude gets full control of the project you allow: it writes and runs Python inside TouchDesigner on your computer, which can reach your files, the network and other programs." The permission is given for a project, but the Python executes on the user's own machine, and its reach goes beyond that project to files, network access and other software.

*Contents.* The plugin includes Tdmcp, which the listing labels "Runs on your computer", and six skills, each with a description saying what it covers and when it should be used:

- td-general
- td-build-planning
- td-chop-family
- td-colab
- td-comp-architecture
- td-dat-family

*Starting point.* One of the six has a fixed place in the order. The td-general skill holds the core TouchDesigner conventions together with the skill map, and it covers workflow phases, naming, paths, tool preferences and universal pitfalls. Its description instructs that it be loaded first on any TouchDesigner task, ahead of every other skill whose name begins with td-.